**`set -x` and stderr output for debugging settings parsing**

`set -x` turns on debug tracing in bash, and the plugin-settings parsing guide of the plugin-dev toolkit for Claude Code suggests it when debugging a parser for `.claude/plugin-name.local.md` files. The guide also echoes the extracted frontmatter and each parsed value to stderr with `>&2`, and warns about unexpected values, such as an `enabled` field that is neither `true` nor `false`.

```bash
set -x  # Enable debug tracing
FRONTMATTER=$(sed -n '/^---$/,/^---$/{ /^---$/d; p; }' "$FILE")
echo "$FRONTMATTER" >&2
ENABLED=$(echo "$FRONTMATTER" | grep '^enabled:' | sed 's/enabled: *//')
echo "Enabled: $ENABLED" >&2
```